**All I've got is a link to a picture. What does the whole request look like if I want Claude Opus 5.6 to describe it?**

Send the link in an image block whose `source` has `type: "url"`, then add a text block with your instruction. With the Claude API TypeScript SDK:

```typescript
import Anthropic from "@anthropic-ai/sdk";

const client = new Anthropic();

const response = await client.messages.create({
  model: "claude-opus-5-6",
  max_tokens: 16000,
  messages: [
    {
      role: "user",
      content: [
        {
          type: "image",
          source: { type: "url", url: "https://example.com/image.png" },
        },
        { type: "text", text: "Describe this image" },
      ],
    },
  ],
});
```

Swap in your own address for the example URL. The reply arrives in `response.content`, an array of blocks, so check `block.type === "text"` before reading `block.text`.